**I renamed my server from `github` to `gh` and now the API refuses the agent. What broke?**

Most likely the link between two arrays. Claude Managed Agents (beta) requires each Model Context Protocol (MCP) server in `mcp_servers` to be referenced by an `mcp_toolset` entry in `tools`, and each `mcp_toolset` must point at a declared server. If you changed only `name`, you broke both rules: `gh` is now unreferenced, and the toolset that still says `github` is dangling. The API rejects an agent definition for either problem.

Update the toolset so that `mcp_server_name` equals the new name:

```json
{"type": "mcp_toolset", "mcp_server_name": "gh"}
```